While replaying saved conversations for a travel-booking agent, Ingrid finds blocks left over from Claude looking through its tools. Her replay code has no class for them.

They are `tool_search_tool_result` blocks of the Claude Messages API. Each has a `tool_use_id`, an optional `cache_control` and a `content` with two possible forms. One is a `tool_search_tool_search_result`, which holds a `tool_references` array. The other is a `tool_search_tool_result_error`, with an optional `error_message` and an `error_code` of `invalid_tool_input`, `unavailable`, `too_many_requests` or `execution_time_exceeded`. Ingrid needs one outer class and two inner ones, selected by `content.type`, to place these blocks in `messages` for `POST /v1/messages`.

```json
{
  "type": "tool_search_tool_result",
  "tool_use_id": "srvtoolu_01Example",
  "content": {
    "type": "tool_search_tool_result_error",
    "error_code": "too_many_requests",
    "error_message": null
  }
}
```